Before launching a pet care advice app, a developer fills a spreadsheet with token counts from test chats. Every row claims a reply of only a few tokens, although the answers run for paragraphs. The logger reads the first event of each stream.

A Messages API stream that uses the web search tool reports `usage` at the start and again near the end, and the figures can differ. Anthropic's example on Claude Opus 5.6 shows:

| Field | `message_start` | `message_delta` |
|---|---|---|
| `input_tokens` | 2679 | 10682 |
| `output_tokens` | 3 | 510 |
| `cache_creation_input_tokens` | 0 | 0 |
| `cache_read_input_tokens` | 0 | 0 |

Input tokens changed as well as output tokens, so correcting only the output column would leave the sheet low. The logger should take its numbers from `message_delta`, where `usage` sits at the top level of the event. In `message_start` it is nested inside `message`.